**Which Claude product do the "limited sandbox" API restrictions belong to?**

*New here. Someone forwarded a note about Claude API calls being rejected from "limited sandboxes." I can't tell which feature that refers to, or whether it's generally available.*

They belong to Claude Managed Agents, which is in beta and uses this beta header value:

```text
managed-agents-2026-04-01
```

A Managed Agents agent can run code in a cloud sandbox, and `limited` is a networking setting for that sandbox. The restrictions are about where a call starts: the Claude API rejects some calls that originate in cloud sandboxes configured with `limited` networking. If your agents run scripts in such a sandbox and those scripts call the Claude API, review them and move the affected calls out before December 14, 2026.